**`/copy` and `/export` in Claude Code**

`/copy` and `/export` are the two Claude Code commands for getting text out of the terminal. They differ in both scope and destination: `/copy` puts the last response on the clipboard, while `/export` writes the whole conversation to a file. Type either one at the Claude Code prompt:

```
/copy
/export
```